`this host is served by a built-in integration` is an error from Claude Code's self-hosted Agent Proxy that means the proxy refuses that host for this session. Changing the bundle, where credentials and allowed domains are set, does not alter the refusal. When the host is `github.com`, check the requirements for Anthropic-managed git. If sessions still need the host, contact your Anthropic account team.